Before scheduling a batch job, a data engineer wants a quick printout of which slash shortcuts her agent will accept. In the Claude Agent SDK, that list is the `slash_commands` field of the system message with subtype `init`, read inside the `query()` loop. Python exposes it through `message.data` on a `SystemMessage`:

```python
import asyncio
from claude_agent_sdk import query, ClaudeAgentOptions, SystemMessage

async def main():
    async for message in query(prompt="Hello Claude", options=ClaudeAgentOptions(max_turns=1)):
        if isinstance(message, SystemMessage) and message.subtype == "init":
            print(message.data["slash_commands"])

asyncio.run(main())
```

In TypeScript the field sits directly on the message, so the check inside the `for await` loop is:

```typescript
if (message.type === "system" && message.subtype === "init") {
  console.log(message.slash_commands);
}
```